Letting Claude Code react to events that come from Model Context Protocol (MCP) servers was the goal of a test that Anthropic made public on December 15, 2026. The announcement appeared on the Claude changelog, carried a Beta label, and asked users for feedback. The feature under test is called MCP events, and at that date it was in beta in Claude Code.